An administrator rolling out a mandatory launcher, a script that Claude Code runs in front of its own processes, often can't restart each machine by hand. Those machines still switch over, but only when a new session begins: the first Claude Code session after the settings push automatically retires any unwrapped on-demand background service left from before. Until that session starts, an idle machine goes on running the old unwrapped service. The settings being pushed are `CLAUDE_CODE_PROCESS_WRAPPER`, supported from v2.1.208 and ignored on Windows, or the equivalent `processWrapper` key, supported from v2.1.210.